**Is it wrong to have two live secrets for an hour?**

Reviewing a change plan at a freight-tracking startup, an engineer objects to one line: for part of the morning, both the old and the new credential for the workspace-management job will exist. He proposes removing the old one before making the new one.

The plan already has the right order. The credential is an Admin API key, which lets a program manage an organization in the Claude Console or in Claude Enterprise. Replacing one means creating the new key while the old key still exists. The team then points the job at the new key and checks that its calls succeed. Deleting the old key comes last, once that check has passed.

The overlap is part of the procedure, and it applies to a Console Admin API key and an Enterprise Admin API key alike.